`usage.output_tokens_details` is an object, or null, in a Claude Messages API response that breaks output tokens down by category. It is a read-only decomposition for observability. Its `thinking_tokens` field shows how many of the billed output tokens were spent on internal reasoning, which may have been summarized before being returned. `usage.output_tokens` remains the inclusive, authoritative total used for billing.

```json
{
  "output_tokens": 900,
  "output_tokens_details": {
    "thinking_tokens": 600
  }
}
```